**Cleaning up after each job: should I rebuild the agent next time?**

*My nightly Rust batch uses Claude Managed Agents. I assumed an agent lives only as long as the job, so tomorrow's run needs a fresh one. Right?*

That assumption is wrong. In Managed Agents, a beta feature, agents are persistent, so the one you created tonight is still there tomorrow. Create it a single time, keep its ID, and hand that ID to each new session:

```rust
use anthropic::types::beta::sessions::SessionCreateParams;

let params = SessionCreateParams::builder()
    .agent(&agent_id) // stored earlier
    .environment_id(&environment_id)
    .build();
let session = client.beta().sessions().create(params).await?;
```

The nightly job then starts a session against the existing agent and has no reason to call `client.beta().agents().create(...)`.